**Lots of our `claude_code.compaction` events have no `precompute_reuse` value. I assumed it was on every one. Is our exporter dropping it?**

A missing value is expected, because Claude Code sets that attribute in only two cases. One is when `trigger` is `"manual"`. The other is when `trigger` is `"auto"` and the compaction is an idle compaction in an interactive terminal session. Any other automatic compaction produces an event without it.

As for what it means: Claude Code's auto-compaction can prepare a summary in the background before the context window fills up. `precompute_reuse` on this OpenTelemetry event records whether a given compaction reused that prepared summary. If you compute a reuse rate, count only the events on which the attribute is present.